Iryna has just taken over a friend's toy shop on Horoshop (Хорошоп). A customer has written to her about a doll priced at zero, and she suspects there are more mistakes. She wants a full picture first, with nothing edited while she looks.

The check-catalog skill in Store Manager for Horoshop by MakeBox, a Claude marketplace plugin, suits that wish because it audits a Horoshop catalog without changing it. According to the plugin's listing, it looks for problems such as products without photos, description or SEO, wrong old prices and discounts, zero prices, and sold-out products that are still shown. The doll falls under the zero-price check. When Iryna is ready to fix things, editing belongs to a different skill in the same plugin, manage-catalog, and the listing says she approves every change.